When a contract comes back with the other party's redlines (their marked revisions), a reviewer wants a summary and a pointer to the changes worth pushing back on. When a draft is full of comment threads, the job is to edit the text each comment is anchored to and reply describing the change. Claude for Word performs both jobs inside Microsoft Word for users on Pro, Max, Team, and Enterprise plans.